No default exists for either the region or the workspace when an application connects to Claude Platform on AWS, which Anthropic runs on AWS infrastructure. A deployment must therefore supply both values itself, in code or in the process environment. The environment route uses `AWS_REGION` for the AWS region and `ANTHROPIC_AWS_WORKSPACE_ID` for the workspace ID. In PHP, the constructor route uses the named arguments `awsRegion` and `workspaceId`:

```php
$client = new Anthropic\Aws\Client(awsRegion: '...', workspaceId: '...');
```

Calling `new Anthropic\Aws\Client()` with no arguments works only when both variables are set.